**Q: How far can Claude post in Slack? Other channels, our second workspace, the channel we share with a vendor?**

Those three cases have three answers in Claude Tag (Claude in Slack). Other public channels are possible: Claude can post into them, under rules that depend on where you make the request. A channel in a different workspace is not possible, since Claude can't post there.

The vendor channel is a Slack Connect channel, meaning one shared with another company. Claude answers there only if an Owner or a Claude Tag admin has turned it on for that channel, and even then it works with limited access. If it stays silent in the shared channel, ask one of those people whether it has been turned on.